**Q: Migrating from `mcp-client-2025-04-04`. Our server entry has no tool settings at all, so I assume the request body can stay as it is?**

It still needs one addition. In the deprecated version of Claude's MCP connector, omitting `tool_configuration` enabled all tools on the remote Model Context Protocol server. The equivalent under `mcp-client-2025-11-20` is an MCPToolset in the `tools` array that has neither `default_config` nor `configs`:

```json
{
  "tools": [
    {
      "type": "mcp_toolset",
      "mcp_server_name": "example-mcp"
    }
  ]
}
```

So the toolset object is present even though it configures nothing; Messages API requests pass `mcp_servers` together with a matching `mcp_toolset`. Set `mcp_server_name` to the `name` of your server entry and update the beta header. The connector remains a beta feature.